**Daily, topic and incident briefs compared**

The `/brief` skill in the legal plugin of Anthropic's knowledge-work-plugins repository has three modes:

```
/brief daily              # Morning brief of legal-relevant items
/brief topic [query]      # Research brief on a specific legal question
/brief incident [topic]   # Rapid brief on a developing situation
```

Some of its instructions to Claude hold in every mode, and others are tied to one mode.

| Instruction | Applies to |
|---|---|
| Note unavailable sources prominently | All three modes |
| Make every item actionable | All three modes |
| Stay concise and link to source materials | All three modes |
| Learn the user's preferences over time | Daily briefs |
| Deliver quickly with available information | Incident briefs |

The rule on unavailable sources exists so that the user knows what was not checked. An item counts as actionable when it has a clear next step or a clear reason for being included. The concision rule asks Claude to point to source materials with links instead of reproducing them in full.

For the daily brief, a morning summary, Claude is told to learn over time what the user finds useful and what the user wants filtered out. For the incident brief the priority is timing: the skill says "Speed matters" and tells Claude not to wait for complete information before producing the report.

None of the three modes provides legal advice, and the skill says that briefings should be reviewed by qualified legal professionals before being relied upon.